**Parameter types allowed for `x-mcp-header`**

`x-mcp-header`, the Model Context Protocol (MCP) annotation that mirrors a tool parameter into an `Mcp-Param-{name}` HTTP header on Streamable HTTP, is restricted by type in revision 2026-07-28. It MUST only be applied to parameters with a primitive type of integer, string or boolean. The type `number` is not permitted. Integer values MUST stay within the safe range for JavaScript, from −2^53+1 to 2^53−1. An annotation on a string parameter is allowed:

```json
"region": { "type": "string", "x-mcp-header": "Region" }
```